**Any price advantage to using DirectBooker in Claude?**

DirectBooker claims one. Its listing in the Claude marketplace says the plugin lets you unlock member prices and special packages that are available only when you book directly with the hotel. Direct booking is the core of its pitch: the listing's headline is "Book hotels direct for better rates and better service," and it also states, "Direct is best. Better rates, better service, better travel." These are the company's own statements about direct booking. The condition to note is that the member prices and packages it mentions depend on the reservation being made directly with the hotel.